Organization settings on Claude Team and Enterprise plans give owners two controls over web access. Under Organization settings > Capabilities, an owner can turn off web search for both Claude Cowork and Chat. Under Organization settings > Claude in Chrome, an owner can turn off Claude in Chrome. These controls are relevant because network egress permissions don't apply to web search or to Claude in Chrome.